**Are Skills in Claude Code cut off from the network?**

*I've used Agent Skills through the Claude API, where they're offline. I assume Claude Code is the same, so I've avoided HTTP calls in my scripts.*

You don't need to avoid them for lack of access. In Claude Code, an Agent Skill has full network access, equal to that of any other program on the user's computer. The offline restriction you remember belongs to the Claude API. Two things follow. A Claude Code Skill that depends on the network won't port unchanged to the Claude API. Also, Skills that fetch data from external URLs carry particular risk, because fetched content might contain malicious instructions, so use Skills from trusted sources and audit any others thoroughly.